An event ticketing company hosts its services on AWS. In early April 2026, a developer there had a working seat-upgrade assistant whose requests were written for the first-party Claude API, and she wanted to run it through AWS without reshaping those requests.

On April 7, 2026, the Messages API became available on Amazon Bedrock in research preview. The new Claude in Amazon Bedrock (`bedrock-mantle`) endpoint, at `/anthropic/v1/messages`, used the same request shape as the first-party Claude API, which suited her existing request format. It ran on AWS-managed infrastructure with zero operator access. The preview had two constraints: it was available in `us-east-1`, and customers had to contact their Anthropic account executive to request access. Those terms soon loosened, because on April 16, 2026, Claude in Amazon Bedrock opened to all Amazon Bedrock customers.